Workspace scoping of login tokens explains most cases of "missing" resources on Claude Platform. A token from `ant auth login` (the Anthropic CLI's interactive sign-in) is bound to at most one workspace, and the Claude API shows only that workspace's resources. If the token in use now is scoped to a different workspace than the one that created an agent, session or file, that resource seems to have vanished. Run `ant auth status` to read the active workspace and compare it with the one used at creation.